A drug safety reviewer at a government agency compares reports of side effects with prescribing information and trial records, one website at a time. He would like Claude to help gather and analyze that material.

Government and regulatory agencies are one of the audiences for the ToolUniverse integration with Claude. For them it is aimed at enhanced regulatory decision-making, better adverse event analysis, faster drug approval processes and comprehensive safety monitoring. Its resources include FDA databases, which cover approvals, prescribing information, adverse events, indications, contraindications and interactions, along with ClinicalTrials.gov. The reviewer installs ToolUniverse as a desktop extension in the Claude Desktop App under Settings > Extensions. ToolUniverse acts only as an integration platform and takes no responsibility for the accuracy, completeness or continued availability of these third-party resources.